**When a supported server tool is still rejected in the Claude API**

An admin who has turned web search off can cause the tool to be rejected for an organization even though the model supports it. A true value in the Claude Models API also has a version limit: it means that one or more versions of the web search or code execution tool work with the model, which may not be all of them. The per-tool entries are `web_search` and `code_execution`, and an overall `supported` flag is true if either tool is supported. All three belong to `capabilities.server_tools`.